`com.anthropic.models.beta.agents` and `com.anthropic.models.beta.sessions` are the Java SDK packages for agent classes and session classes in Claude Managed Agents (beta). The first holds what defines an agent: its create params, model wrapper, `auto` policy class, toolset params and tool config params. The second holds what starts a session: its create params, the typed agent reference and the async tools params.

```java
import com.anthropic.models.beta.agents.AgentCreateParams;
import com.anthropic.models.beta.agents.BetaManagedAgentsAgentToolset20260401Params;
import com.anthropic.models.beta.agents.BetaManagedAgentsAgentToolsetDefaultConfigParams;
import com.anthropic.models.beta.agents.BetaManagedAgentsAutoPolicy;
import com.anthropic.models.beta.agents.BetaManagedAgentsModel;
import com.anthropic.models.beta.agents.BetaManagedAgentsWebFetchToolConfigParams;
import com.anthropic.models.beta.agents.BetaManagedAgentsWebSearchToolConfigParams;
import com.anthropic.models.beta.sessions.BetaManagedAgentsAgentParams;
import com.anthropic.models.beta.sessions.BetaManagedAgentsSessionAsyncToolsEnabledParams;
import com.anthropic.models.beta.sessions.SessionCreateParams;
```